Ableton Knowledge, a plugin in the Claude marketplace made by Ableton, has four tools for searching product manuals. Its listing names them as follows:

```
search_live_manual
search_push_manual
search_move_manual
search_note_manual
```

Each name refers to one Ableton product: Live, Push, Move and Note. These four are part of the nine tools listed for the plugin.